**Q: Where do I get Anthropic's commerce agents blueprint, and where can I read about it or see it running?**

There are three addresses. The code, which includes working implementations of a shopping agent and a merchant agent built on Claude, can be forked from the repository at `github.com/anthropics/commerce-agents`. The engineering deep-dive on how the blueprint was built is at `claude.com/blog/the-anatomy-of-effective-commerce-agents`. The demos for each vertical are at `claude.com/solutions/commerce`, which is also where you request a working session. Anthropic's sales team can be contacted to learn more, schedule a demonstration or discuss how to implement the blueprint in your organization.